# Worked example: quoting on an incomplete plant profile

Suppose a plant uses Claude for Manufacturing, a reference plugin from Anthropic's `claude-plugins-official` repository, to quote a machined part from a drawing. Its config profile, the stored plant setup, lacks a live CAD connector, machining data, ERP cost fields and a labor rate. The plugin's contract prescribes the following.

1. **Design.** With neither Autodesk Fusion nor a custom CAD connector live, `rfq-to-quote` skips its design step, and its hours fall back down the ladder, labelled. `design-space-explore` cannot generate variants and names exactly what is needed. `trade-study-report` is unaffected.
2. **Hours.** `quote-build` and `rfq-to-quote` derive hours from the drawing on library defaults. These hours rank as first-principles and carry the label "library defaults, not plant data". An assumed setup or tool-change figure is used, and it is named in every variance it drives.
3. **Costs.** `quote-build` reads standard cost, then average cost, then last purchase price from the ERP, naming the field behind each figure. A field equal to the sell price is never treated as a cost. `supplier-quote-request` and `daily-production-report` follow the same order.
4. **Labor.** The skill looks for an `MFG_*` environment variable, then a confirmed rate, then a placeholder (an assumed rate). Finding none, `quote-build` blocks the line the rate feeds, and the gaps list names the rate without a value.

If the estimator now types the labor rate into the `quote-build` conversation, it is neither used for that run nor repeated. The skill offers the onboarding step 10 update, where a rate is asked for directly and shown once in the approval draft.

A missing rate limits other skills too: `daily-production-report` prices scrap only and states downtime is unpriced, while `breakdown-diagnosis` gives downtime in hours only.